Centralized Management, at admin.claude.com, is where a Compliance Access Key for a Claude Enterprise parent organization is created. A parent-organization key can access every organization under the parent through the Compliance API. The key-creation steps on the claude.ai API settings page do not produce one; they yield a key for a single organization. Decide on coverage beforehand, because a key's access is set when it is created.